An auto shop owner asked only for customer lookups, and he assumes that switching on one lookup gives him one lookup. Anthropic's build-connector skill, found in the small-business plugin, warns that `enable_zapier_action`, the Zapier MCP server call that turns actions on, "does not behave like a menu."

Two behaviors cause the mismatch. An enable call with no action named turns on every action the app has, including delete, send-email and raw API request. Naming an action doesn't fully settle it either, because enabling one can switch on a related bundle: asking for one "find" action may enable four. The shop owner could therefore have more live than he requested, so the skill names the specific action, checks with `inspect_zapier_actions`, and trims with `disable_zapier_action`.